**Dictating a prompt in the Claude Code VS Code extension**

To speak instead of type in Claude Code for VS Code, put focus on Claude and press `Cmd+D` (Mac) or `Ctrl+D` (Windows/Linux). The same keys stop voice dictation once it is running. Searching the Command Palette for a dictation entry won't find one, because the command is left out of it. The command's identifier is `claude-vscode.toggleDictation`.